**Billing a user profile requires naming it**

A platform that wants a Claude API request billed to a user profile, the registration of one of its end customers, has to say which profile. The `anthropic-user-profile-id` header is where the profile to bill is named. If `billing_policy.bill_to` has the value `"user_profile"` and the request identifies no profile, the API answers with HTTP status 400 and this error code:

```
error_code: "user_profile_required"
```